# Design note: a Claude Tag channel inventory for a Slack Enterprise Grid

**Goal.** List the channels that Claude Tag has set up across a company's Enterprise Grid, which is Slack's grouping of several workspaces. The inventory uses the Claude Tag API, a beta available to Claude Enterprise organizations only.

**No Grid resource.** The API gives the Grid no ID and doesn't treat it as a resource. The inventory is therefore built from workspaces and channels.

**Ownership.** An active Grid connection makes the organization the owner of each Grid workspace that another organization hasn't connected. After such a workspace is set up, meaning Claude Tag holds a settings record for it, it needs no special handling.

**Owned workspaces without a record.** A workspace owned only through the Grid answers `404` before setup. This applies to List Slack Workspaces filtered by its Slack ID, to a listing of its channels, and to a lookup of a channel in it that isn't set up. The job must not read that status as proof that another organization owns the workspace. Setting up a channel there is permitted and creates the workspace's record too, with no settings.

**An extra listing pass.** Channels shared with the whole Grid can be stored under the Grid's Slack org ID instead of a workspace's ID. That ID begins with `E` and appears as `slack.workspace_id` on those channels. After its per-workspace calls, the job calls List Slack Channels once more with the org ID as `slack_workspace_id`.

**Settings the job can't trace.** Those channels inherit whatever an owner stored on the Grid itself. The setting's source reports `slack_workspace`, but passing its ID to Get Slack Workspace yields `404`. The report directs readers to claude.ai for these settings.